**How to set up MongoDB Atlas for the Claude Cookbook RAG tutorial**

These steps prepare the database for the Python notebook "How to build a RAG system using Claude and MongoDB" in the Claude Cookbook (March 2024). In that retrieval-augmented generation (RAG) chatbot, MongoDB Atlas stores tech news articles and their embeddings, and Claude answers from the retrieved records.

1. Register for a free MongoDB Atlas account, or sign in if you already have one.
2. Choose "Database" in the left-hand pane. The Database Deployment page opens and lists any existing clusters.
3. Click "+Create" to create a new cluster.
4. Whitelist the IP address of the host that runs Python. When you are building a proof of concept, 0.0.0.0/0 admits any IP.
5. Once the cluster is deployed, click its "Connect" button to see the connection options for various language drivers.
6. Copy the cluster's URI, which is the only connection detail the notebook needs. Save it in Google Colab Secrets as `MONGO_URI`, or put it in a `.env` file or equivalent.
7. Open the cluster page and click "+ Create Database". Name the database `tech_news` and the collection `hacker_noon_tech_news`.
8. Create a vector search index, which lets a question typed into the chatbot be searched against the records in `hacker_noon_tech_news`. Use the Atlas JSON editor, name the index `vector_index`, and enter this definition:

```json
{
  "fields": [{
    "numDimensions": 1536,
    "path": "embedding",
    "similarity": "cosine",
    "type": "vector"
  }]
}
```

The definition indexes the `embedding` field as a vector of 1536 dimensions, compared by cosine similarity. With the cluster, database, collection and index in place, the notebook moves on to data ingestion.